**List Workspace Rate Limits**

List Workspace Rate Limits is a Claude API endpoint in the Organization group that lists a workspace's rate limits. It uses the `GET` method, and the workspace is chosen by the `workspace_id` segment of the path. It is distinct from List Organization Rate Limits (`GET /v1/organizations/rate_limits`), which lists Messages API rate limits for the organization.

```
GET /v1/organizations/workspaces/{workspace_id}/rate_limits
```